# Code review: a first REVIEW.md for a backend service

A pull request proposes this root `REVIEW.md`, the file of review-only instructions for Code Review in Claude Code:

```markdown
# Review instructions

This repository contains the orders service and its database layer.

Be stricter about real bugs. Post fewer nits.
Check our team rules.
```

**On the repository description.** This line is general project context and doesn't change how a review behaves. Move it to `CLAUDE.md`, which Claude Code reads for every task.

**On "stricter about real bugs".** To redefine 🔴 Important, state which classes of finding are Important and which are Nit at most. You can escalate here too, for example by treating any `CLAUDE.md` violation as Important.

**On "fewer nits".** Give a number. A cap on the 🟡 Nit comments that one review posts keeps reviews actionable.

**On "our team rules".** Write out each rule you want flagged on every pull request.

Suggested replacement:

```markdown
# Review instructions

## What Important means here

Reserve Important for findings that would break behavior, leak data,
or block a rollback. Style, naming, and refactoring suggestions are
Nit at most.

## Cap the nits

Report at most five Nits per review.

## Always check

- New API routes have an integration test
- Log lines don't include email addresses, user IDs, or request bodies
- Database queries are scoped to the caller's tenant
```

Some `REVIEW.md` instructions need the root file on a protected default branch, so protect that branch after merging.